**Two Claude Code messages that point to forced-login managed settings**

After you add a gateway credential through `ANTHROPIC_AUTH_TOKEN`, `ANTHROPIC_API_KEY`, or `apiKeyHelper`, Claude Code may respond with `This machine's managed settings require a first-party login`. A second form, `Administrator policy requires a Cloud gateway sign-in`, appears if the administrator's managed settings give `forceLoginMethod` the value `"gateway"` or additionally define `forceLoginGatewayUrl`. Both messages have the same origin: the machine's managed settings contain `forceLoginMethod` or `forceLoginOrgUUID`, and those keys are incompatible with all three credential sources.